Version 1.32.0 of the `ant` CLI, announced September 10, 2026, added a command that attaches your terminal to a Claude Managed Agents session:

```
ant beta:sessions connect
```

Once attached, you can follow the session live, send messages, and allow or deny tool calls that are waiting for approval. Passing `--web` serves the Claude Console's session viewer locally and opens the session there instead.